**Can I send one computer use beta header at the start of a conversation, and will either header work for either older version?**

No on both counts. The two earlier beta versions of Claude's computer use tool need the header on every request, and each version has its own:

| Tool version | Beta header |
| --- | --- |
| `computer_20251124` | `computer-use-2025-11-24` |
| `computer_20250124` | `computer-use-2025-01-24` |

Over HTTP, the first pairing looks like `anthropic-beta: computer-use-2025-11-24`. The requirement comes from the computer use tool alone; bash and text editor tools in the same request don't need the header. The newer `computer_toolset_20260801` toolset is sent with no beta header at all.